When a demand arrives, counsel using the litigation-legal plugin (anthropics/claude-for-legal) can get an options analysis and a cross-check against the portfolio, with a handoff to intake if the demand graduates to a matter:

```
/litigation-legal:demand-received
```

Opening a new matter is a separate job. It involves a uniform set of questions, the creation of matter.md and history.md, and an addition to the portfolio log, and it is run with:

```
/litigation-legal:matter-intake
```